# Pull request: drop the thinking budget when moving from Claude Opus 4.6 to 4.8

**What changes.** The contract-analysis job calls the Claude Messages API. This PR switches it from Claude Opus 4.6 (`claude-opus-4-6`) to Claude Opus 4.8 (`claude-opus-4-8`) and rewrites its thinking settings.

Before:

```json
{
  "model": "claude-opus-4-6",
  "max_tokens": 16000,
  "thinking": {"type": "enabled", "budget_tokens": 8000}
}
```

After:

```json
{
  "model": "claude-opus-4-8",
  "max_tokens": 16000,
  "thinking": {"type": "adaptive", "display": "summarized"},
  "output_config": {"effort": "medium"}
}
```

**Why the model ID can't change alone.** The old settings use manual extended thinking, the legacy mechanism in which `budget_tokens` gives Claude a token target for thinking. Opus 4.6 accepts either that or adaptive thinking. Opus 4.8, like Opus 4.7, accepts adaptive thinking only, and `type: enabled` with a budget returns a 400 error on every Claude 4.7 or later model.

**Why `thinking` stays.** Opus 4.8 thinks only when the request sets the parameter, so deleting it would switch thinking off.

**What replaces the 8000.** That number was never a hard ceiling. It was a target, counted against the full thinking and not the returned summary, and it had to stay below `max_tokens` because this job doesn't use interleaved thinking. Adaptive thinking has Claude decide when and how much to think, and `effort` inside `output_config` steers the depth. The scale runs `low`, `medium`, `high`, `xhigh`, `max`, and whether the last two are available depends on the model.

**Why `display` is new.** Claude 4.6 and earlier models default to `"summarized"`, so the job received summaries without asking. Claude 4.7 and later models default to `"omitted"`, which leaves the `thinking` field of each block empty. Our logs record those summaries, so the request now asks for them.